**Q: Our self-hosted Claude Managed Agents stack uses `docker-compose.egress.yml` on top of the main file, plus a custom project name. What do I set before running rollback commands?**

Export two variables in the terminal where you run Compose. The first, `COMPOSE_FILE`, has to list every file that the stack uses, including `docker-compose.yml` itself:

```bash
export COMPOSE_FILE=docker-compose.yml:docker-compose.egress.yml
```

If you also have a `docker-compose.override.yml`, add it to that list. The second is `COMPOSE_PROJECT_NAME`: export your custom project name under it.

This setup applies when you redeploy the old release and when you later reapply the idle cleanup limit, which governs deletion of idle sessions' files. In the same terminal, also run `unset ANTHROPIC_BASE_URL ANTHROPIC_API_KEY ANTHROPIC_AUTH_TOKEN` so that your server doesn't use those values for model calls.